**Q: A friend on Pro connected her Mac to a Claude Code cloud session with Claude Desktop v5.11492.5. We're on the Team plan. Is that version all we need too?**

The Team plan asks for more. Connecting a computer to a Claude Code cloud session on Team requires Claude Desktop v19.28495.0 or later, on macOS or Linux.

There is also an admin step. An Owner of your organization has to go to **Organization settings > Claude Code** (claude.ai/admin-settings/claude-code) and turn on two toggles: **Remote Control** and **Remote tool calling**. Both must be on. As on the other supported plans, the connection works in sessions you start yourself outside a project.